Moving Python code from Amazon Bedrock to Claude Platform on AWS involves swapping both the package and the client class. Replace `anthropic[bedrock]` with `anthropic[aws]`. Then retire the old client, which is `AnthropicBedrockMantle` on `bedrock-mantle`, or `AnthropicBedrock` or the Bedrock SDK on `bedrock-runtime`. The replacement is a beta, platform-specific client named `AnthropicAWS`:

```python
from anthropic import AnthropicAWS

client = AnthropicAWS()
```